A person who signs up through Claude's dialog box should land in the same account on return, by either route. The connector test page on claude.ai checks this for the beta feature sign-up from your connector. Create the account with **Connect** and **Continue with Claude**, confirming the pages match your test server's. After logging out of your product, return through **Test again** and **Continue with Claude**. After another logout, use **Test again** and **Use a different login**, which should show your login page, then your Claude sign-in button.